After an interrupted session, work on a VillageSQL (MySQL) extension can carry on from the last gate that was completed, a gate being one of the quality checks in the build's phases. The user triggers this by saying `resume`, which is accepted at any point. The feature belongs to the `vsql-extension-builder` workflow in VillageSQL Skills, a plugin listed in the Claude marketplace.